**Moving the lab notebook, leaving the chatbot**

A battery materials company has two Claude apps in one workspace: an experiment-planning notebook and a public careers chatbot. It decided that only the notebook's sealed records go to its own bucket. The developer wonders how to split them without breaking the chatbot's deployment.

The beta offering involved is Enterprise Frontier Safeguards (EFS), Zero Data Retention for eligible organizations. On Claude Platform it applies to a whole workspace, so separate workspaces are how to use it for only some traffic.

The developer creates a new workspace, sets up EFS for it with the company's bucket, and sends the notebook's requests with that workspace's Developer API key or workspace ID. The chatbot needs no change, because a new workspace leaves existing workspaces and their Developer API keys as they are.